The helplines that a person sees in Claude's crisis support resources depend on where that person is, because location guides the selection toward relevant, local services. Those services are drawn from a worldwide directory of crisis helplines that have been verified. The organization that curates the directory and keeps it maintained is ThroughLine, which Anthropic works with for this purpose.